**A nightly warm-up job that breaks after a feature is added**

Imagine a scheduled job that loaded a system prompt into the Claude prompt cache without trouble until a teammate added structured outputs to the shared request builder. The warm-up allows zero output tokens, yet it now carries a setting that presupposes output, so the Claude API refuses it. `output_config.format` is one of four such settings; the others are `stream: true`, extended thinking (`thinking.type: "enabled"`), and `tool_choice` set to `{"type": "any"}` or `{"type": "tool", ...}`. Combined with `max_tokens: 0`, any of them returns `invalid_request_error`.